**Q: A session I start locally in the Claude Code desktop app is stuck on that computer, isn't it? I'd love to carry on from my phone.**

It isn't stuck there. Claude Code on desktop has a button labeled "Continue with Claude Code on the web", which moves a local desktop app session to the cloud. After the move, you can pick the task up from the web, or from your phone using the Claude mobile app. So you can begin a task in the desktop app, press that button, and continue on another device. Anthropic announced this option on February 20, 2026, along with other updates to Claude Code on desktop.